**Would exponential backoff eventually get a stuck Compliance API project delete through? It keeps saying the API cannot delete the attached sessions.**

No. That 409 from `DELETE /v1/compliance/apps/projects/{project_id}`, seen on projects in the new projects experience, repeats on every retry until the cause is removed.

When the blocker is a thread connected to the owner's computer, the owner can disconnect the computer from the thread in Claude, resolve the thread, or delete the thread. Send the delete again afterward.

In most cases the owner can instead delete the project in Claude, although that route can also leave some sessions. If neither approach works, contact your Anthropic representative and include the `request-id` response header.